**A second review that knew nothing about the first**

Priya, a backend developer, had a `code-reviewer` helper in Claude Code go through her authentication module. When she requested another review for the authorization logic, the helper started cold, so she pasted its earlier findings back in by hand.

The helper is a subagent, a specialized assistant that works in its own context window. In Claude Code, every subagent invocation creates a new instance and does not continue an earlier one. To carry on with an existing subagent's work, Priya asks Claude to resume it:

```text
Use the code-reviewer subagent to review the authentication module
[Agent completes]

Resume that subagent and have it analyze the authorization logic
```

Claude then continues the same subagent with the full context of its previous conversation, and the pasting is unnecessary.